Every tier of a differentiated English language arts lesson works on the same core reading and writing tasks, and the teacher needs a note on each one that is separate from what students are asked to do. Anthropic's `k12-lesson-differentiation` skill (repository anthropics/k12-teacher-skills) handles this by splitting each task into two facets: `student` carries the task, while `teacher` carries one plain sentence on the difficulty and what to watch for. In `differentiation.json`, each faceted task gets its own key, running from `shared.t1` to `tN`.

```
shared.t1..tN: {teacher: "the difficulty and what to watch for, as a plain sentence", student: <the task>}
```